**An interrupt lands while the approval dialog is open**

A reviewer is reading a request from a Claude Managed Agents (beta) agent to use a custom tool. Meanwhile the session is interrupted and the call closes; a denial sent by a different client could close it as well. The reviewer then approves. If the application simply confirms and runs the tool, it executes work for a call that is no longer open. This gap exists in any simple loop that decides what to do from the call's `evaluated_permission` value without noticing that the call closed during the review.